# Case study: one consultant's paperwork on an annual Claude plan

Maya is a consultant who bought an annual Claude plan on the web. Her year shows how billing works for web-purchased Pro, Max, and Ultra plans.

Her subscription invoice comes once a year, when the plan renews. A colleague on a monthly plan gets one every month. Both subscriptions keep renewing automatically until they are canceled.

Maya has also enabled usage credits, and she uses auto-reload, which purchases credits automatically. These purchases are billed apart from her subscription, each with its own receipt, and the same goes for a usage bundle she bought herself. In her renewal month, auto-reload also made a purchase, so two receipts arrived: one for the plan and one for the usage credits. After each charge, Anthropic emailed the document to her billing email address, where a search for the subject line "Your receipt from Anthropic" finds it.

Midway through the year, Maya started billing through a company. Her earlier invoice carried her own name and address, since those details come from the payment method at the moment an invoice is issued. She went to **Settings > Billing**, updated her payment method, and checked "Use a different name on invoices" so that the company name would appear. She also added the company's VAT ID, since a paid Claude account can hold a tax or VAT ID. Both changes applied to future invoices only, and the invoice she already had stayed as it was.